Forecasting what an exam is likely to emphasize, and practicing weak subjects for the bar, are two jobs covered by the law-student plugin in Anthropic's Claude for Legal. The forecast comes from an analysis of past exams, run with `/law-student:exam-forecast`. Practice aimed at weak subjects arrives as essay questions or as Multistate Bar Examination (MBE) questions, and the command that supplies them is `/law-student:bar-prep-questions`.